`skill_name_taken` is the `error_code` of a 409 response from Create Plugin Version in the Claude Plugins API (Claude Enterprise organizations only). It applies when the Plugin is in the organization's library marketplace and the uploaded version adds a skill bearing the name of an organization skill that this API does not list. The version is refused. The code appears at `error.details.error_code`, and the conflicting name is given in `details.skill_name`.